`getCommandClient()` is the method that returns the command channel, the feature for custom messages between session participants, in the Zoom Video SDK for Web. The Zoom plugin in Anthropic's knowledge-work-plugins repository calls this the key difference from the native SDKs: Linux and Windows use `getCmdChannel()`, and Web does not.

```javascript
const cmdClient = client.getCommandClient();
```

Here `client` is the object created by `ZoomVideo.createClient()`, and the call comes after `client.join()`.